**Claude Code `/rewind` skipped some paths. Why?**

*I rewound a Claude Code session and it told me it skipped a few paths. Some files in my project are symlinks into another folder. I thought rewind put everything back.*

Those links are the likely cause. Claude Code 2.1.216 (July 20, 2026) changed `/rewind` so that it no longer restored or deleted files through symlinks or hard links at tracked paths. The same change made it report how many paths it skipped, which is the count you saw. The rule covers both kinds of link and both actions, restoring and deleting. A skipped path was not restored or deleted by the rewind, so check those linked files yourself if you want their earlier contents back.